Read, Write, WebSearch, WebFetch and MCP tools in Claude Code are not covered when sandboxing is configured through settings, and neither are hooks or internal commands. `Bash` is the single tool that the setting reaches. According to the settings examples README in the anthropics/claude-code repository, this is the scope of the `sandbox` property, which administrators configure in a Claude Code settings file.